**A command-line wrapper with help text to fill in**

The tools team at an animation studio wraps the API in a small command-line program for managing the setups that its agents use. Each subcommand's help text should state the access required.

For Claude Models on Google Cloud (Anthropic managed), those setups are environments, which have seven IAM permissions:

| Permission | Route |
| --- | --- |
| `environments.create` | `POST /v1/environments` |
| `environments.list` | `GET /v1/environments` |
| `environments.update` | `POST /v1/environments/{environment_id}` |
| `environments.archive` | `POST /v1/environments/{environment_id}/archive` |
| `environments.delete` | `DELETE /v1/environments/{environment_id}` |
| `environments.get` | `GET /v1/environments/{environment_id}`, plus reads of the work queue |
| `environments.processWork` | Worker actions on work items, such as polling |

The help text can add roles too. Subcommands built on `environments.get` or `environments.list` run with `roles/claude.viewer`, and the other five permissions call for `roles/claude.user` or `roles/claude.admin`. Some routes might not be available to a given organization.